Signature Version 4, usually shortened to SigV4, is the AWS request-signing method that Claude Platform on AWS treats as its enterprise-native authentication path. It works with the IAM policies, roles and auditing that an organization already has in AWS. Claude Platform on AWS also accepts API keys, which are intended for simpler integration paths such as local development and scripts.